**I thought `is_error` was the only way to tell Claude how a tool call ended. A colleague mentioned a `status` field. Does that exist?**

It does. A `tool_result` block in the Claude Messages API accepts an optional `status` that states where the tool call stands after that result. The values are `"running"`, `"completed"` and `"failed"`. Both `completed` and `failed` end the call, and `failed` has the same meaning as `is_error: true`. `running` keeps the call open, but only for a request-defined custom tool that the model called directly, and the request must declare the `wait_20261101` tool. Never send `status` together with `is_error`.

```json
{"type": "tool_result", "tool_use_id": "call_1", "status": "failed", "content": "Lookup failed"}
```